A fitness company ships two mobile apps that both obtain Anthropic API credentials on the device. Amara, the mobile lead, wants a weekly breakdown of credential attempts by app, by device key and by workspace.

Her data comes from the Claude Compliance API. On `GET /v1/compliance/activities`, a `platform_app_attest_authentication` activity records an attested mobile device trying to exchange an Apple App Attest assertion for credentials, and its optional `event_data` object holds the details of the attempt. `external_client_id` is the registered external client that the device presented, for example "clid_01HXZ4J2N8K5P7R9T3V6W1Y4M0". `kid_hash` is a truncated hash of the device's attested key identifier, so it is not the full identifier. `workspace_id` is the tagged ID of the workspace that the minted token is bound to.

Each of the three is optional and can be null, as can `event_data` itself.